# Handover note for the next maintainer of our Rust agent service

You are inheriting a service that runs Claude Managed Agents (beta) through the Anthropic Rust SDK. These are the parts that you will touch most.

Each job opens a session against an agent and an environment that already exist. Their IDs go into a `SessionCreateParams`, and one awaited call in the beta namespace does the rest:

```rust
let session = client.beta().sessions().create(params).await?;
println!("Trace: https://platform.claude.com/workspaces/default/agents/sessions/{}", session.id);
```

That second line prints the link to the session's trace. It says `default` because our API key is in the Default workspace. Should you move to a key from another workspace, put that workspace's ID where `default` is.

After creation, the service streams the session's events over SSE (server-sent events). Two functions in that loop are ours, not the SDK's, and their parameters match: the tool's name, then its input as a `serde_json::Value`.

```rust
fn approve(name: &str, input: &serde_json::Value) -> bool
fn run_custom_tool(name: &str, input: &serde_json::Value) -> String
```

The `Value` type explains why `serde_json` is a dependency. A fresh project gets it with `cargo add serde_json`.

`run_custom_tool` produces the output that we send back as a custom tool's result. `approve` decides on tool calls that pause for approval. Ours asks the operator at the console. You may replace the prompt with a rule of your own that inspects the name and the input, since either approach is legitimate. Whichever you choose, it has to deny when no one is watching the run, and it must never allow every paused call.